**"Git LFS is required by this repository but is not installed"**

This Claude Desktop message means that the repository depends on Git LFS and that Git LFS is missing. The fix has three steps. First, install Git LFS from git-lfs.com. Second, run this command:

```bash
git lfs install
```

Third, restart the Claude Desktop app.